Kenya, Rwanda, and communities across the Global South were named as places for possible geographic expansion of an education partnership whose Claude-based assessment work had taken place in India. Alongside that expansion, the partners were looking into educational digital public infrastructure, with knowledge graphs included. The two organizations exploring these ideas were Anthropic and the education nonprofit Pratham, as reported in the customer story that Anthropic published about Pratham.